# Briefing for Estimators: What Stays in Your Hands

Anthropic's Claude for Manufacturing plugin includes a skill, `customer-inquiry-intake`, that reviews RFQs (requests for quote) and recommends bid or no-bid. At three points it reports what it found and leaves the call to you.

**After a hard stop.** If a request needs the wrong process entirely, falls outside your size envelope, or requires a certification the plant does not hold, the automated sequence halts. You receive a no-bid recommendation and its specific reason, and no customer questions have been drafted yet. The halt applies to the sequence alone. The inquiry remains open, nothing is cancelled or closed, and you can override and carry on.

**When weighing comparables.** The cost evidence comes from closed work orders for similar jobs. The skill instructs Claude to identify each work order, with its date, the grounds for treating it as comparable, and its age. How much an older one counts is yours to judge. The skill's reference file, `bid-no-bid.md`, points out that a job from two years ago was priced in a different material market.

**When a customer goes quiet.** After the configured interval without an answer, the inquiry is shown to you as *stale*, together with its provisional recommendation and the questions still outstanding. The rule reads: "Stale is a visibility change, never a status change." Silence never causes the skill to cancel, decline, close or no-bid an inquiry. You can quote the job with exclusions or drop it on purpose, and both count as decisions. Letting it age out unnoticed does not, and the file names that as the single most common route into the unbid book.